# Worked example: moving a Mac fleet to one Claude Desktop machine profile

A company runs Claude Desktop on its own inference provider. Its Macs are on macOS 13 or later, and employees have standard accounts. During a pilot, the MDM (the company's device management system) installed a Claude Desktop `.mobileconfig` profile for individual user accounts. The administrator now prepares the full rollout.

**What the pilot left behind.** Because each profile was installed for a single account, it is a user profile, which some MDMs call user level. The MDM delivered it to `/Library/Managed Preferences/<user>/com.anthropic.claudefordesktop.plist` without any manual copying. In Claude Desktop's order of precedence this path is in the middle: above local settings in `~/Library/Application Support/Claude-3p/configLibrary/`, and below `/Library/Managed Preferences/com.anthropic.claudefordesktop.plist`, where a profile installed for the whole computer lands. That whole-computer profile is the machine profile, or computer level in some MDMs.

**Consolidating.** The administrator builds one machine profile that holds the complete configuration. The pilot's user profile contains keys that are still needed, so those are copied into the machine profile first. Only then is the user profile removed, which leaves each Mac with a single Claude Desktop profile.

**Restricting profile installation.** To make the MDM the installer of profiles, the administrator sets Apple's `allowUIConfigurationProfileInstallation` restriction to `false`. It works on these Macs because it applies from macOS 13 onward. The help desk is told about a side effect: employees can no longer install certificates on their own.

**Picking the installer.** Since the accounts are standard, the administrator deploys the `.pkg` of Claude Desktop 7.37095.0 or later, so that updates install with no administrator prompt.